`query_engine.query()` on the top-level engine of the Claude Cookbook "Multi-document agents" notebook (Python, LlamaIndex, published March 2, 2024, LLM set to Claude Opus 5.5) produces several Claude API requests per call. The engine routes the question to a per-city `ReActAgent`, which calls a tool and then answers. Every sample query in the notebook logged four POST requests to the endpoint below, even though each involved only one tool call.

```text
HTTP Request: POST https://api.anthropic.com/v1/messages "HTTP/1.1 200 OK"
```